Marcus, a revenue operations lead, assumed that giving Claude access to sales calls meant handing over someone's Gong login. He had even drafted a message asking a senior account executive to lend hers, and he wondered whose account would be the fairest one to borrow.

No borrowed login is needed. With the Gong connector in Claude Tag, Claude connects to Gong with its own credential, not a person's. That credential is an access key and access key secret that a Gong technical admin generates, and an admin enters both in the connect form under **Organization settings > Claude Tag > Claude's connectors**. One caveat applies: the key is tied to the admin who created it, so a dedicated admin account should be used where possible. Claude can then pull call summaries and deal context in channels where the connector is on.